Claude for commerce, an open-source blueprint for building shopping and merchant agents on Claude, implements each agent three ways, and the three differ in reach. Its Messages API runtime and its Claude Agent SDK runtime can target the Claude API, Amazon Bedrock, Claude Models on Google Cloud (Google managed), or Microsoft Foundry, and they can also go through your own gateway. Its Claude Managed Agents path runs on the Claude API. The blueprint is a reference implementation to fork and adapt, not a supported product or hosted service.